**Blast Radius: install and uninstall**

Blast Radius, the Claude Code mod that holds risky shell commands for a Proceed or Cancel decision, can be installed from a local plugin marketplace. The `claude-code/mods` folder of the claude-code-playground repository serves as that marketplace. From inside that folder, add it and then install the mod at user scope:

```bash
claude plugin marketplace add ./
claude plugin install blast-radius@claude-code-playground-mods --scope user
```

Removal uses the matching uninstall command:

```bash
claude plugin uninstall blast-radius@claude-code-playground-mods --scope user
```